**Do I have to set `LITELLM_MASTER_KEY`, or can I start the proxy and add it later?**

Set it first. A LiteLLM proxy with no master key accepts every request without authentication. Anthropic's example LiteLLM configurations for the Claude Office add-ins (Claude for M365), whether they route to Anthropic, Amazon Bedrock, Vertex AI, or Azure, all read the master key from that environment variable through these lines of `config.yaml`:

```yaml
general_settings:
  master_key: os.environ/LITELLM_MASTER_KEY
```

Since the file holds only a reference to the variable, `LITELLM_MASTER_KEY` must be set before the proxy starts. The value should be a long random string beginning with `sk-`, and only administrators should have it, since it gives full admin access to the proxy. LiteLLM is third-party software that Anthropic doesn't endorse, maintain, or audit.